**I've never built a form before and I'm a bit nervous about it. If I use Jotform inside Claude, do I have to lay out every field myself?**

You don't. The Jotform connector for Claude starts from a description: you say what information you want to collect, and Jotform generates a complete form. You then refine that form by continuing the conversation. One example request from Jotform's marketplace listing is "Create an employee satisfaction survey with a 1–5 rating scale, department field, and optional comments." If the result needs changes, you ask for them in plain language, such as adding a field or changing the order.